Which organization does a signed checkpoint belong to? In Anthropic's Access Transparency transparency log (beta), your organization UUID is the value that ties a checkpoint to you, so the Compliance API that you are checking cannot be its supplier. That rules out the Activity Feed's `organization_uuid` field, even though it holds an identical value. Open `platform.claude.com/settings/organization` in the Claude Console, copy the UUID there and append it to `axt.anthropic.com/` in your own code. The resulting string, `axt.anthropic.com/<organization UUID>`, is the log's origin, and it too is derived by you and not read from a response.